An architect named Daniel is drafting an integration plan. His company's Anthropic organization already has HIPAA readiness enabled, and he would like organization-wide events such as `external_key.failed` delivered to an HTTPS URL that his team monitors. He also wants a script that lists those URLs.

The Claude API feature that matches this description is organization webhook endpoints, which belong to the organization rather than to a workspace and are listed with `GET /v1/organizations/webhooks`. Daniel cannot build on it, because the feature is unavailable to any organization that has HIPAA readiness enabled. For organizations without that setting, two more conditions apply. The feature is in beta, so every request needs the header `anthropic-beta: webhooks-2026-10-07`, and Anthropic has to turn it on for the organization. Requests that miss either of those two conditions return `404`.